More than 400 million academic papers from three collections (Semantic Scholar, OpenAlex, and PubMed) are searched when a user poses a research question in plain language through one Claude marketplace connector, according to its listing. The connector is Consensus. The stated purpose of handing back the most relevant studies is that an answer can then cite the research supporting it.